**We still run on Claude Opus 4.6. With the 5-series out, I figured the Opus 4 models had been dropped from the current list. Have they?**

Three Claude Opus 4-series models remain among the current recommended models on the Claude API, and yours is one of them. They are Claude Opus 4.8 (`claude-opus-4-8`), Claude Opus 4.7 (`claude-opus-4-7`) and Claude Opus 4.6 (`claude-opus-4-6`). Each has Active status, a 1M-token context window and 128K max output tokens, the same size limits as Claude Opus 5.6, 5.5 and 5. You can check the live limits through the Models API. In the Python SDK, with `client` as your API client:

```python
m = client.models.retrieve("claude-opus-4-6")
m.max_input_tokens   # context window (int)
m.max_tokens         # max output tokens (int)
```